**Q: Quick check on the Zoom Video SDK for Web. When the chat privilege changes, the payload field is `chatPrivilege`, not just `privilege`. Correct?**

Correct. The `chat-privilege-change` event fires when the chat privilege changes, and its payload has one field, `chatPrivilege`, of type `ChatPrivilege`:

```typescript
client.on('chat-privilege-change', (payload: {
  chatPrivilege: ChatPrivilege;
}) => {});
```

The shorter name belongs to a different event. The screen share event `share-privilege-change` passes a field called `privilege`, of type `SharePrivilege`, so the two handlers read differently named fields. Both shapes are documented in the events reference for the Zoom Video SDK for Web that comes with the Zoom plugin, a partner-built Claude plugin in the anthropics/knowledge-work-plugins repository.